March's numbers for a nonprofit's bookkeeper are scattered across downloads, email attachments and the desktop, and she wants Claude Cowork to write the month's variance commentary from the right versions. The fix is a working folder, meaning a single folder on her machine that Cowork is pointed at.

She drags in four things: the actuals, the prior period, the budget and the chart of accounts. A typical layout looks like this:

```
FY26-Close / March
  actuals-mar-2026.xlsx
  actuals-feb-2026.xlsx
  budget-FY26.xlsx
  chart-of-accounts.pdf
```

Then she points Cowork at that folder. It serves in both directions: Cowork reads the files from it and writes the finished narrative back into it, so the draft ends up beside the numbers it came from.